**Q: Passing `organization_id` when listing plugin versions with our parent-wide audit key. Sometimes 400, sometimes 404. What's the difference?**

On the Claude Plugins API endpoint `GET /v1/organizations/plugins/{plugin_id}/versions`, the two codes point to different problems with `organization_id`. A 400 comes back when the value is neither an organization UUID nor an `org_`-prefixed ID. A 404 comes back when the organization is not a child of the key's parent, or when the Plugins API is not available in that organization. The API is available only to Claude Enterprise organizations, so a Claude Platform (Claude Console) organization or one with HIPAA readiness enabled falls in that second 404 case. Check the format after a 400, and the organization itself after a 404.